A tooling developer named Andre has a script that reports whether the verification stage of his company's automated pull-request reviews is switched on. It prints "off" whenever the value is missing, and the administrators insist they never disabled anything.

The script misreads an absent field. In the Claude Compliance API's `claude_code_review_config_updated` activity, returned by `GET /v1/compliance/activities`, `verification_enabled` is an optional boolean that says whether the verification stage of Claude Code Review is now enabled for the organization. It is absent when the organization has set no preference, and in that case the default applies. Andre should handle three outcomes: `true` for enabled, `false` for not enabled, and a missing value reported as "no preference set, default applies".